Back from two weeks away, Ingrid, an Owner of a consulting firm's Claude Enterprise organization, wants to know whether any Claude settings moved during her absence and whether the overall picture is improving. Until now she has compared old screenshots by eye.

The security center does this tracking for her. It is the Claude Enterprise page that compares settings across chats, Claude Cowork and Claude Code with Anthropic's recommended configuration. She reaches it from the account menu by choosing "Organization settings" and then "Security posture."

Two parts of the page address her questions. Markers flag controls that were recently added and controls whose value recently changed, which tells her where to look first. Trends over time show how the organization's results have moved, so she can see the direction without keeping her own history.